An IT administrator at a regional logistics firm already does much of her daily work in Claude, and her company runs its credential tooling on Delinea products. She wants to know whether she can reach those systems from the same place, instead of moving between two windows all afternoon.

The Claude marketplace lists a plugin for this purpose, named Delinea Secret Server. Its listing describes it as a way to "work with Delinea Secret Server and the Delinea Platform from Claude." It covers both the Secret Server product and the Delinea Platform. The listing names three kinds of work: finding and using secrets without exposing passwords, running SQL reports, and managing folders, users, groups, roles and access requests. She can find it at claude.com/marketplace/plugins/delinea-secret-server.